**Q: I'm filling in an architecture diagram and need a box labeled "operated by" for Claude Managed Agents. We might use AWS or Google. Is it the same company everywhere?**

No, the label changes with the platform, and the two AWS routes differ from each other:

| Platform | Who operates Claude Managed Agents |
| --- | --- |
| Amazon Bedrock | AWS |
| Claude Platform on AWS | Anthropic |
| Claude Models on Google Cloud (Anthropic managed) | Anthropic |

So "on AWS" alone doesn't settle it. Only Amazon Bedrock is AWS-operated, and there the agent's built-in tools run in your own AWS account or on your own machine. Claude Managed Agents is in beta on all three platforms.